A recruiter named Dana wants invented résumés and job ads to try out her screening prompt, and she is unsure how to present that prompt so it reads as material to write a test for. The Claude Cookbook notebook "Generate synthetic test data for your prompt template" (Python, Claude API) has a layout for this. Its meta-prompt, the instruction that asks Claude for a test case, places her template inside `<Prompt Template>` tags. It then explains that the "variables" are placeholders to be filled in later and lists their names inside `<variables>` tags:

```
<Prompt Template>
{{PROMPT_TEMPLATE}}
</Prompt Template>
Your job is to construct a test case for the prompt template above. This template contains "variables", which are placeholders to be filled in later. In this case, the variables are:
<variables>
{{CONSTRUCT_VARIABLES_NAMES}}
</variables>
```

For Dana, the list would hold `RESUME` and `JOB_AD`, one name per line.